**Which failures does the Claude API's Python client try again?**

A Python call to the Claude API that hits a 429 Too Many Requests or a 5xx server error isn't abandoned after the first try. The same holds for a 408 Request Timeout, a 409 Conflict, a connection error, or a request that times out. With default settings, the first attempt can be followed by two more, for a maximum of three. This behavior is the built-in retry logic of the Anthropic Python SDK, and it needs no configuration.